Python developers who want to call Claude Platform on AWS through the beta `AnthropicAWS` client should check how their interpreter is managed before installing. Homebrew Python on macOS, like other externally managed setups, may make pip stop with `externally-managed-environment`, the PEP 668 error. Running `python3 -m venv .venv && source .venv/bin/activate` first gets around it. The package to install is `anthropic` with the `aws` extra:

```bash
pip install -U "anthropic[aws]"
```